The operator of a Claude apps gateway can set a spend cap on the people who connect to Claude Code through it. That cap belongs to the operator and is separate from the limit on usage credits, which Claude Code reports as `You've hit your monthly spend limit`. You can recognize the gateway operator's cap by its lowercase wording, `spend limit reached`.